**GitLab status is missing while GitHub still works**

Two developers on one team compare screens. The one whose repository lives on GitLab gets no status for her merge request in her coding session, while her colleague on GitHub still has his pull request found for him.

That split is expected in Code sessions of Claude Desktop on third-party (3P) when the managed-configuration key `disableNonessentialServices` is `true`. The app then doesn't read the status of GitLab merge requests or Gerrit changes. GitHub pull requests aren't affected by the setting.

Their administrator should know that the GitHub lookup continues. To find a session's pull request, the app looks up the name of the session's branch on the repository's GitHub host, using the user's own GitHub sign-in, and it does so even before the branch is pushed. Reading GitLab and Gerrit status requires the key to be at its default, `false`.